Tomasz, a front-end developer writing his first Claude Code mod in JavaScript, wants one of its hooks to fetch a status page. A hook is a function that runs when an event fires. He has been hunting for the object that gives the hook access to the network and wonders whether he has to set it up himself.

He already has it. Every hook in a Claude Code mod receives the mods API, the set of methods a mod calls to act, as its first argument, named `$`. The methods are grouped in namespaces such as `$.ui`, `$.fs`, `$.command`, `$.tool` and `$.http`. For his request he uses `$.http.fetch` in the hook that answers a `/sitecheck` command he registered earlier:

```javascript
on('command.run', { command: 'sitecheck' }, async ($, e) => {
  const response = await $.http.fetch('https://status.example.com/api')
  return { text: response.ok ? response.text : 'Failed with status ' + response.status }
})
```